**New here. Where do I actually click to contact support for the Claude API?**

For the Claude API or the Claude Console, start from your Console account:

1. Log in to Console.
2. Click your initials or name in the lower left corner, then choose "Get help."
3. When the support messenger opens, click "Send us a message" to begin chatting with Fin, Anthropic's AI support bot.
4. Click "Accept" and pick your issue from the options.
5. Add any details you're prompted for.

Support for Claude itself follows the same steps, except that you log in to your Claude account. There's also a shortcut: while logged in to either account, click the icon in the lower right corner of any Help Center page to open the messenger.